Whenever someone asks Dana why her hand-drawn memoir comics matter now that images can be generated in seconds, she ends up saying "they just do." She wants vocabulary that is more precise than that, mostly for her own decisions.

The Creative Value Lens supplies it. It is the first analytical tool in Claude Academy's course "AI Fluency for creative work", and it names three kinds of value that creative work produces: Creative Expression, Human Connection and Distinctiveness. The course examines each dimension, then how the three interact, and it also considers how authenticity relates to the value of creative work. Dana could take one of her comics, analyze it against all three dimensions, and see where its value lies before making any choice about AI.